Three people at a ski-resort lift-pass company saw the install credential when it was handed over on a call, and the developer wonders whether that matters now that Claude Enterprise's connection to their booking tools is set up.

It does matter. The credential is the setup token of an MCP tunnel in Claude Enterprise. An Owner issues it so that the stack's setup component can add its certificate authority (CA) to the tunnel through the tunnel certificate API, which is in beta. Finishing the install doesn't disarm the token: whoever holds it can add a CA to the tunnel or revoke one until the token expires or is revoked.

With the **Setup token** certificate option, the developer should ask an Owner or Primary Owner to revoke the token under **Setup tokens** on the tunnel's page as soon as setup passes. The running install keeps working, because it doesn't need the token.